`file.upload.file_id` identifies the file on a Claude for M365 `file.upload` span, the OpenTelemetry span sent for each uploaded file. It holds the Anthropic Files API identifier. When the file stays in the add-in instead, the value is `local_` followed by a random UUID, and when the upload fails the attribute is absent. The same span carries `file.upload.size_bytes` for the file size, `file.upload.mime_type` for the MIME type, and the Boolean `file.upload.success`.